An investor relations officer wants to see how his company's share price compares with what it and its rivals actually earned over their last four quarters, and he asks how a preview report arrived at that multiple. The measure is LTM P/E, a price-to-earnings ratio built on the latest four quarters of earnings per share (EPS). The earnings-preview-single skill in the S&P Global plugin (Anthropic's financial-services repository) calculates it for each company as the latest price divided by the sum of the most recent 4 quarterly EPS values. It tells Claude to check `peer-eps.csv` to see which 4 quarters are available for each ticker. The quarters used are then recorded alongside the result, as in the skill's sample row from `calculations.csv`:

```
D,ltm_pe,24.2x,price/ltm_eps,"price=65.46,ltm_eps=2.70,quarters=Q4_2024+Q1_2025+Q2_2025+Q3_2025"
```